**Three setups all called "test"**

An astronomy club's image-stacking project has accumulated several agent sandbox setups with vague labels, and nobody remembers which one includes the image libraries. A volunteer decides to start again properly.

Claude Managed Agents (beta) calls such a setup an environment. In Python it is created with `client.beta.environments.create`, which takes a `name` and a `config`. The name should be unique and descriptive so that environments can be told apart. Inside `config`, `"type": "cloud"` selects a cloud sandbox, while `packages` lists software to install and `networking` controls outbound access:

```python
environment = client.beta.environments.create(
    name="astro-stacking-numpy",
    config={
        "type": "cloud",
        "packages": {"pip": ["numpy"]},
        "networking": {"type": "limited", "allow_package_managers": True},
    },
)

print(f"Environment ID: {environment.id}")
```

If the club preferred to run sandboxes on its own infrastructure, self-hosted sandboxes would be the alternative to `type: cloud`.